**Q: Beginner question, sorry! People keep saying "tool use" about Claude. Does that mean I can hook up my own functions for it to call?**

Yes, that is the idea. Tool use lets developers equip Claude with their own custom tools so that it can interact with external client-side tools and functions to perform tasks. In its March 13, 2025 announcement of token-saving updates for Claude 3.7 Sonnet on the Anthropic API, Anthropic gave two examples of such tasks: extracting structured data from unstructured text, and automating simple tasks via APIs. Anthropic noted that Claude was already capable of working with client-side tools, and the announcement added a token-efficient way for Claude 3.7 Sonnet to call them.